`response.content` in the Anthropic Python SDK holds the content blocks of an extended thinking response, and `block.type` tells them apart. A `"thinking"` block has its text in `block.thinking` and a signature in `block.signature`. A `"redacted_thinking"` block has `block.data`. A `"text"` block carries the final answer in `block.text`. On Claude Sonnet 5.5, `block.thinking` is empty unless the request set `"display": "summarized"`.

```python
for block in response.content:
    if block.type == "thinking":
        print(block.thinking)
        print(block.signature)
    elif block.type == "redacted_thinking":
        print(len(block.data))
    elif block.type == "text":
        print(block.text)
```